An Anthropic SDK client that uses Workload Identity Federation is constructed with no API key, and application code then calls the Claude API as usual. The SDK exchanges the identity provider's JWT for a short-lived Anthropic access token, sends that token on every request, and reruns the exchange before the token expires. The underlying HTTP token-exchange request matters in two cases: when you are debugging, and when your language has no SDK support. Its response follows RFC 6749 §5.1.